**Q: Version control for Claude plugins. Possible?**

Yes, Claude plugins support GitHub sync. A plugin is a package of skills (task instructions for Claude) and connectors (access to your tools) that you distribute to specific teams or your whole organization. To put plugins under version control, connect a private GitHub repository as a plugin marketplace. From then on, changes to a plugin merge through your normal pull request process and sync to users automatically. If someone improves the reconciliation skill in your Finance plugin, they open a pull request, it gets merged, and the update auto-syncs to users. The help article "Manage plugins for your organization" describes how to structure the repository.